**My Claude Code mod's `ui.offer` handler fires more often**

*Question:* I maintain a mod that listens to `ui.offer` for toasts. It's now being called at times when there's no toast at all. What else triggers it, and how do I filter?

*Answer:* Claude Code 2.1.348 (December 15, 2026) changed `ui.offer` for mods so that it also fires before a prompt suggestion is generated. The purpose is to let a mod decline the suggestion. If your mod only cares about toasts, match on the place to hear only those:

```
place: "toast"
```

A mod that wants a say in prompt suggestions can leave that match off and decline a suggestion when `ui.offer` fires ahead of it.